**A scheduled Ruby job of ours wakes up, needs to record everything a Claude Managed Agents session has done so far, and exits. Streaming feels like the wrong tool. What else is there?**

Poll the session's event history. The Anthropic Ruby SDK has a list call for session events, which works as an alternative to the server-sent events stream:

```ruby
client.beta.sessions.events.list(session.id).auto_paging_each do |event|
  puts "#{event.type}: #{event.id}"
end
```

Events come back in pages, and `auto_paging_each` walks through all of those pages for you, so your block runs once per event with no paging code of your own. If the job branches on the kind of event, remember that `event.type` is a Symbol in Ruby: compare it with `:"agent.message"`, not with the string `"agent.message"`.